Two architects compare notes over lunch. One says Claude now opens websites in a panel beside his Claude Cowork tasks. The other, who has a Max plan and runs Claude Desktop on Windows, has seen nothing like it and wonders whether her setup is excluded.

Her setup qualifies. The panel is the built-in browser in Claude Cowork, a browser inside the Claude Desktop app that Claude uses for web tasks. It is rolling out gradually, so two eligible people may get it on different days, and someone who doesn't see it yet should check back in a few days.

The rollout covers Cowork in Claude Desktop for macOS, Windows and Linux (beta). The plans are Pro, Max and Team, plus Enterprise plans where an owner has enabled the built-in browser.